**Flagged messages in Claude Science**

A flagged message in Claude Science (beta) can lead Claude to switch models or to pause during the conversation. Three Claude Help Center articles, one per model family, say which kinds of requests can be flagged and what happens next:

* Why Claude switched models in your conversation with Opus models: support.claude.com/en/articles/16049681
* Why Claude switched models in your conversation with Sonnet models: support.claude.com/en/articles/17161993
* Why Claude switched models in your conversation with Fable models: support.claude.com/en/articles/15363606